**Claude Managed Agents: effects of separating harness and sandbox**

Claude Managed Agents keeps the harness, which calls Claude, apart from the sandbox, where the agent's code runs. Anthropic lists three further consequences of this separation. An agent doesn't depend on one sandbox surviving its whole run. Sandboxes start only when a tool needs them. Session history lives outside the sandbox as an event log.